Catching a broken `.py` file right after Claude edits it takes only a parse attempt. Read the bytes with `"rb"`, hand them to `ast.parse`, and report "Syntax check passed" if nothing is raised. An `OSError`, `SyntaxError` or `ValueError` becomes a "Verification failed" message, and non-Python files go unchecked. For the text editor tool of the Claude API (`str_replace_based_edit_tool`), this Python example is named `verify_changes` and needs `ast` imported.

```python
def verify_changes(file_path):
    try:
        if file_path.endswith(".py"):
            with open(file_path, "rb") as f:
                ast.parse(f.read(), file_path)
            return "Syntax check passed"
        return "No checks defined for this file type"
    except (OSError, SyntaxError, ValueError) as e:
        return f"Verification failed: {e}"
```